A reviewer grading Claude's summaries of legal documents can look at whether the facts are right, the legal terms and references are correct, the text is condensed, the structure holds steady across documents, the language is clear, and the arguments are depicted fairly. In order, those checks correspond to the suggested success criteria of factual correctness, legal precision, conciseness, consistency, readability, and bias and fairness.